The `policy-drafting` skill of the employment-legal plugin (in Anthropic's anthropics/claude-for-legal repository) states its purpose this way: "A policy that's right for California may be wrong (or unnecessary) in Texas." Its answer is to draft one core policy and then generate state supplements where the jurisdictional footprint, the set of states and countries in which the company has employees, requires different rules. The skill's output also flags where the law is currently shifting.